Custom Meeting UI (Web) is a use case in `zoom-general`, the cross-product reference skill of the partner-built Zoom plugin in Anthropic's knowledge-work-plugins repository. It covers building a custom video UI for a real Zoom meeting in a web app using Meeting SDK Component View. The skills it needs are `zoom-meeting-sdk-web-component-view` and `zoom-oauth`. The skill's routing rules say not to send this kind of request to `zoom-video-sdk`.